**A chatty question:** So I run a little shop, and I'm hoping to send Claude a big pile of product photos in one go through Amazon Bedrock. My model is Claude 4.6 or later with the 1M-token context window on `bedrock-runtime`, so I can just throw everything in, yes?

**The answer:** Check the size of the request as well as the tokens. Amazon Bedrock limits a request payload to 20 MB, and that cap is separate from the model's context window. A request with many images, or with large documents, might reach 20 MB while it's still under the token limit. Having a 1M-token window therefore doesn't guarantee that all your photos fit in a single request.